The Layers API is what a Zoom App, an app that runs inside the Zoom client during a meeting, uses for immersive experiences. The in-meeting apps use-case guide in the partner-built Zoom plugin (GitHub repository anthropics/knowledge-work-plugins) shows how its setup begins. The app imports `zoomSdk` from `@zoom/appssdk` and awaits `zoomSdk.config` with two capabilities, `runRenderingContext` and `clearRenderingContext`.

```javascript
import zoomSdk from '@zoom/appssdk';

await zoomSdk.config({
  capabilities: ['runRenderingContext', 'clearRenderingContext']
});
```